**Reusing agent definition files on Bedrock**

Yusuf keeps his agents, memory stores, a skill and a vault described in files under version control. His organization wants those agents on Amazon Bedrock, and he is about to write a second set of files for it.

A separate set isn't necessary for agents and memory stores. `ant apply`, a command of the `ant` CLI (the official Claude Platform command-line tool), manages both on Bedrock from the same files used elsewhere. Its requests go where the `beta:bedrock:*` commands go: `https://bedrock.{region}.amazonaws.com/anthropic`, or the URL given in `--bedrock-base-url`. He selects Bedrock with `ANTHROPIC_BEDROCK_REGION` or `--bedrock-region`.

His skill and vault are a different matter. Bedrock doesn't have skills, environments, vaults or deployments, and `ant apply` stops when it reaches one of them, so Yusuf leaves those out when applying to Bedrock.